An admin who wants to roll Claude out to Outlook users, everyone or only chosen people, without each of them facing a separate consent prompt, has four steps to follow. Sign in at https://admin.microsoft.com, the Microsoft 365 Admin Center, and open Settings, then Integrated apps. Search Microsoft AppSource for "Claude for Outlook". Deploy it to the intended audience. Last, complete the Microsoft Graph admin consent step.